**My project CLAUDE.md overrides my user CLAUDE.md in the Agent SDK, right? More specific wins?**

No, the Claude Agent SDK has no hard precedence rule between CLAUDE.md levels. The levels are additive: when a project file and a user file (`~/.claude/CLAUDE.md`) both exist and both of their setting sources are enabled, the agent sees the two together. If one says to use tabs and the other says spaces, the result comes down to how Claude interprets the conflict.

There are two ways to handle this. You can write the files so their rules don't contradict each other. Or you can state the precedence yourself in the more specific file, with a line such as "These project instructions override any conflicting user-level defaults".